**Seeing only your own queries on a shared role**

Three reporting scripts at a retailer all assume one AWS IAM role. The developer maintaining one of them lists recent Amazon Redshift statements and finds queries she never wrote mixed in with hers.

This is the default behavior of `ListStatements` in the Amazon Redshift Data API. According to the redshift-api skill reference in Anthropic's claude-tag-plugins repository, the `RoleLevel` field defaults to `true`, and that setting returns statements run by any session assuming the same IAM role. The other two scripts share her role, so their statements appear alongside hers.

Setting `RoleLevel` to `false` restricts the list to the current IAM session:

```json
{"RoleLevel": false, "Status": "ALL", "Database": "dev", "ClusterIdentifier": "my-cluster"}
```

A colleague who wants the view across all three scripts can leave the field out or pass `true`.